**Claude for Outlook on third-party connection paths**

Claude for Outlook has two extra requirements on any third-party connection path (LLM gateway, Bedrock direct, Vertex AI direct, or Foundry direct). First, it needs Microsoft Graph admin consent for `Mail.ReadWrite`, `Calendars.Read`, `User.Read`, and `offline_access`, granted via Anthropic's app or the organization's own Entra app registration. Second, Claude Opus 4.7 or later, or Claude Sonnet 5 or later, must be available on the connection path.